Badger Maps (Standard) for Claude, the marketplace listing of the Badger Maps field sales platform, has two small tool groups alongside its account, route and check-in tools. The follow-up group has two tools:

```
list_future_followups
list_overdue_followups
```

The user group also has two:

```
find_user
get_user_profile
```

These four tools are part of the 21 that the listing names.